Before shipping a forum assistant, a developer spends an afternoon hunting for the switch that turns on safety filtering for his Claude API requests. He finds no setting or request option for it and worries that his traffic is going unchecked.

He has not missed anything. Anthropic runs real-time safeguards on Claude API inputs and outputs by default, and there is no additional opt-in filter to enable.

If he wants more checking than the default, the place to add it is his own application. Developers can build their own moderation layer there, and Anthropic's developer docs contain moderation guidance. Anthropic's suggested advanced safeguards name two approaches: using Claude for content moderation, and running a moderation API against all end-user prompts before they are sent to Claude to ensure they are not harmful.